Long material in a skill, such as a policy, a table or a spec, should be read only when it is needed. Anthropic's single agent loop kit arranges this by keeping such material in separate files inside the skill's folder and having the skill link to them. A policy document, for example, would be saved as `reference/policy.md` and linked by that path. The links are collected under the heading "Reference", the last headed section of `skill/templates/skill-template.md` in anthropics/single-agent-loop-kit.